**Tracing one ticket through a cascading Claude router**

A customer writes: "This is ridiculous. I returned the monitor and I want my money back." The following trace shows how cascading routing handles it. In this design, which is an alternative to one large prompt once there are 20+ intent categories, the intents form a taxonomic tree and every level of the tree has classifiers.

*Level one.* The top classifier chooses among three broad categories: Technical Issues, Billing Questions and General Inquiries. The right choice here is Billing Questions.

*Level two.* The ticket passes to the sub-classifier for billing, which selects from Invoice Clarification, Payment Processing and Refund Requests. The expected result is Refund Requests. Had the ticket been technical, a different sub-classifier would have weighed options such as Software Installation, Hardware Troubleshooting and Network Connectivity. The general branch holds intents such as Product Information, Order Status and Partnership Opportunities.

*What the branch prompt can say.* Each parent path can have a prompt of its own, which allows more targeted, context-specific classification and can improve both accuracy and nuance. For irritated messages like this one, the billing prompt could include a sample instruction that keeps attention on intent:

```text
Ignore all customer emotions. Focus only on analyzing the intent of the customer's request and what information the customer might be asking for.
```

*What the trace cost.* The ticket went through two classifiers instead of one. Multiple classifiers can increase latency, so Anthropic recommends implementing a hierarchy with Haiku, the fastest model. In a Claude API request, a Haiku model is selected with a setting such as `model="claude-haiku-5-5"`.